"A result arrived." is one of three texts with which Anthropic's Python loop for async tools on the Claude Messages API answers a `wait` call. The answer is a `tool_result` with no `status` field.

```python
if late_results:
    wait_answer = "A result arrived."
elif running:
    wait_answer = f"No news. The wait ended after {held_seconds} seconds."
else:
    wait_answer = "No call is running."
```

`late_results` holds final results of slow calls that have finished, `running` holds unfinished calls, and `held_seconds` is measured with `time.monotonic()`. In the `user` message, the response's own results come first and the late ones follow.